"What do I put in the status report?" asks the lead of a CNC shop's machining-setup assistant on Claude Mythos 5.1. The last history edit has been cleared from the request pairs, and management wants evidence of progress.

In a preserved-thinking migration on the Claude API, a break is the point where an edit to sent content invalidates later `thinking` blocks. Once `prefix_diff.py` shows clean first-break pairs (the two requests where each conversation first broke), the replay probe is run again on the same slice of conversations as before. Two numbers are compared with the previously kept state of the harness: the share of conversations with a break, and the turn of the first break. His report might read "30 of 50 conversations broke before, 4 of 50 now, and the first break moved from turn 2 to turn 19."